When a quote line lacks a geometry estimate, Claude is instructed to report that the design step did not run and to give the reason. That line loses rung 3, the confirmed design, from the hours ladder of routing, actuals, confirmed design and first principles. Hours come from whichever rungs exist, and in Chain 1 (RFQ to quote) this happens after Gate 3, where design, tolerance reading and operation list are confirmed. The rule is part of quote-build in Anthropic's Claude for Manufacturing plugin.